Marisol runs a small translation business and uses Claude most days. She has decided to pay for it, but she keeps seeing three plan names and isn't sure whether they all refer to subscriptions or whether one of them is something else entirely. Her workaround so far has been a sticky note with the three names and a question mark beside each.

All three names, Pro, Max, and Ultra, are paid plans for Claude. The Claude Help Center treats them as one group and keeps them together in a single collection of articles named "Pro, Max, and Ultra plans". Marisol can open that collection at https://support.claude.com/en/collections/5953830-pro-max-and-ultra-plans and read about the three plans in one place. Its articles are sorted into four sections: General, Pro plan, Max plan, and Ultra plan.